A user of a home brewing assistant pastes a forum link and the agent receives an error. Asked to look up the same topic, the agent gets results with no error at all, though that forum is missing from them. The developer suspects two separate bugs.

Both come from one setting. The assistant runs on Claude Managed Agents (beta header `managed-agents-2026-04-01`) in a cloud environment with `limited` networking, and the environment's `allowed_hosts` list does not match the forum's host. At runtime the two web tools react differently to an unmatched host:

- `web_fetch` returns an error result with the code `url_not_allowed`.
- `web_search` leaves out results from that host.

A failed fetch is visible, while a filtered search result is simply absent. To let both tools reach the forum, the developer adds its host to `allowed_hosts` and confirms that the tools' own domain lists permit it.